**What goes into the test copy of an agent**

A test copy is a duplicate of your Claude Managed Agents (beta) agent, used to evaluate a new model before you update the original. Give it the new model, your draft prompt changes (system prompt, skills and the messages you send), the model settings you have chosen, and your chosen advisor, the second model that an agent consults. Run typical tasks on both agents, then compare results, cost and latency.